An editor at a game studio deletes an obsolete lore entry from the shared notes that a story-writing agent uses. Minutes later the entry exists again, containing a fresh paragraph from the agent.

The studio runs Claude Managed Agents (beta) in a self-hosted sandbox, and the lore entries are memories in a memory store attached with `access: "read_write"`. A worker process keeps local file copies and syncs them with the store. When a memory was deleted in the store but changed in the sandbox since the previous sync, the worker treats it as a conflict and creates the memory again from the local file at the next sync. The deletion in the store is undone. This case differs from the other two conflicts: when the memory changed in the store, the store's version replaces the agent's edit or deletion.